`swift-lsp` is the one skill included in Swift LSP, a plugin in the Claude marketplace. The skill relies on SourceKit-LSP for real-time Swift code intelligence and applies to `.swift` files. With it, Claude gets instant error detection, go-to-definition, find-references and type info. Among the phrases the listing gives for triggering the skill is "swift lsp".